**Matching two sets of records and sorting the differences**

At month end, a fund accountant holds the firm's summary books and the detailed records behind them. He needs to line them up, see what fails to match, and get a first idea of why each difference exists.

The `gl-recon` skill, part of the GL Reconciler plugin in the Claude marketplace, is built for this matching work. Its listing says it reconciles the general ledger to the subledger for a trade date or a period. Matching happens at the position level or the transaction level. The skill surfaces breaks, meaning the items that do not match, and classifies each break by its likely cause.

Because `gl-recon` accepts a period as well as a single trade date, it covers the accountant's whole month. The listing says to use it for daily or month-end reconciliation. Its classification gives a likely cause for each break.